**Budgeting rate limits for attempts that drop from fast to standard**

Ten server-side fallback attempts do not always equal ten requests. Should each of them be refused at fast speed on the fallback model and then run at standard speed, the Claude API counts twenty, because every such attempt counts as two. Server-side fallback is the retry of a refused request on another model, and the limit affected is that model's requests-per-minute limit.